**Q: I've never used python-pptx. What does the starter code in the pptx-author skill look like?**

The pptx-author skill in Anthropic's financial-services repository shows this pattern:

```python
from pptx import Presentation
from pptx.util import Inches, Pt

prs = Presentation("./templates/firm-template.pptx")  # if a template is provided
# or: prs = Presentation()

slide = prs.slides.add_slide(prs.slide_layouts[5])    # title-only
slide.shapes.title.text = "Valuation Summary"
# ... add tables / charts / text boxes ...

prs.save("./out/pitch-<target>.pptx")
```

After the imports, the script opens the firm template if one is provided, or calls `Presentation()` with no argument otherwise. It adds a title-only slide from `prs.slide_layouts[5]` and sets the heading through `slide.shapes.title.text`. Tables, charts and text boxes go in next, and `prs.save(...)` writes the deck to a path under `./out/`.